Folder paths that differ from one user to the next could be written with `~` or with environment variables like `%APPDATA%` and `%OneDriveCommercial%` on third-party (3P) deployments of Claude Desktop starting on 2026-06-18. An administrator could also pre-select an individual folder so that it showed up as a ready chip at the start of a new task, and folders configured by an administrator no longer triggered the "Create workspace folder?" prompt. The path expansion and the pre-select option belong to the `allowedWorkspaceFolders` setting, as updated in v1.14271.0.